A single H1 per page, worded to match or closely reflect the title tag, is the heading rule for search-optimized marketing content in Anthropic's knowledge-work-plugins repository. Below it, H2 and H3 headings should describe their content and take secondary keywords only where natural. For images, the alt text should describe the image and carry a keyword when one is relevant. These three items appear on the on-page SEO checklist of the marketing plugin's content-creation skill.